**Q: Effort sensitivity: measure on the new Claude model or the old one? How many runs?**

Use the old model, and one or two cheap cells are enough. Run it at an effort level different from your baseline's and compare. Do this before spending anything on the model × effort grid of your cost-reduction search.

Effort sensitivity is the third signal of the round-0 diagnostic and the only one that needs fresh runs; output-token share and turns per task are read from the baseline repeats you already ran to gauge noise. Together the three tell you where to budget repeats. These cells also normally supply the low-effort billing texture that the cost-plausibility screen uses to project each tier's low-effort cost.